An article about hydrogen stocks turned up among the results for a question about the best tech stock in the sample run of the Claude Cookbook's Claude and MongoDB RAG tutorial, dated March 6, 2024. The entry, filed under the company name Air Products & Chemicals, was one of five articles passed to the model as context. It shows that retrieved documents can be loosely related to the query rather than exact topical matches. The tutorial calls its chatbot a naive RAG system, and the step that fetched the hydrogen article is its MongoDB vector search, run through the `$vectorSearch` aggregation stage.